# How to update a mod for Claude Code 2.1.333

Mods extend Claude Code by hooking events and calling the `$` object. These steps cover changes in version 2.1.333 that a mod author can check.

1. **Fix exact origin comparisons.** `next.origin` on a mod's own `$` calls now includes `pluginId`, and `isOfficial` where it applies. A test that compares that origin exactly needs these fields.

2. **Identify callers of your nouns.** A noun is something a mod provides for mods to call. Its events now carry `agentId` and `tool_use_id` in `next.origin`, so a hook can see which subagent or tool call asked. Open `/plugin` and read the new `Used by` row for the mods that call the noun.

3. **Add streaming where you want it.** Write a streaming method as `async function*`. A second parameter declared without a default is handed `{ signal }`. The names below are placeholders:

   ```js
   async function* method(first, second) {
     // second is handed { signal }
   }
   ```

4. **Register work that should finish at exit.** With `$.session.waitUntil`, runs of `claude -p` and SDK runs wait for the registered work when exiting, for no more than 30 seconds.

5. **Validate.** Run the validator:

   ```bash
   claude plugin validate
   ```

   It now lists the names the mod spells at its `$.command.register`, `$.tool.register` and `$.agent.register` calls. It also lists mods whose `ui.key` hook, which handles key presses in the terminal, may take Enter in the prompt box.